**Q: When dpa-review finds that a DPA and our privacy policy disagree, I'd expect the DPA to be the faulty one. True?**

Usually not, by the skill's own account. The dpa-review skill in Anthropic's claude-for-legal privacy-legal plugin notes that mismatches usually mean the privacy policy is stale rather than the Data Processing Agreement wrong, though someone has to fix one of them. The check exists because a signed DPA can't promise something the policy doesn't cover, and vice versa. Claude asks whether the policy lists the DPA's processing purposes, whether any DPA clause looks like a sale under CCPA when the policy says "we never sell data", and whether the DPA's subprocessor list matches the categories the policy names. Any mismatch gets flagged.